**`other_tool_use_ids`: verdicts that match no action**

To make his logs tidy, Björn, a backend developer at a shipping company, had the gateway replace the identifier on each tool call with one of its own. Since then, the provider's decisions on Claude's actions seem to go nowhere.

The Claude Desktop diagnostic report names the cause: a `no_verdict` line with reason `other_tool_use_ids`. The provider ran the Auto mode review and returned verdicts, its decisions on each action, but under IDs that none of the response's actions has. Björn's fix is to stop rewriting them and return the provider's `tool_use` IDs unchanged. Those `id` values appear in the `content_block_start` streaming events, or in the `content` array of a non-streaming response. He then starts a new session to test again.